Sending a picture to Claude from a Swift app on Apple platforms needs no manual translation into the Claude API's image format. Supply the image through the normal `LanguageModelSession` API, and Claude for Foundation Models (beta) converts it. The models this applies to are those with image input among their capabilities, and they declare that support as the framework's vision capability.